Cross-project access in Claude Code Projects (public beta) lets Claude in all your other projects look into one project once you turn access on for it. Claude can then read that project's conversation, its threads (the parallel sessions that each handle a task), its files, and its instructions, and in some cases its project memory. The access goes beyond reading: Claude can also stop, rename, archive, or restore that project's threads. It is offered on Pro, Max, and Ultra plans, and every project starts with it off.